The competitive-brief skill in Anthropic's product-management plugin lists four kinds of situation in which it should be used. These are informing product strategy or feature prioritization, building sales battle cards, prepping board or investor materials, and deciding where to differentiate versus where to achieve parity. In each case the skill produces a competitive analysis brief for one or more competitors or for a feature area.